Camera, microphone and notification permissions are prechecked, as needed, at the very start of an Android Zoom Meeting SDK app's life, together with app boot. SDK initialization comes afterward, as step two, through an `InitSDK`-style flow in the Android layer. This order, with permissions first and initialization second, comes from the Android Lifecycle Workflow in the Zoom plugin, a partner-built Claude plugin that lives in the anthropics/knowledge-work-plugins repository on GitHub.